With web search enabled in a Claude chat, Claude invokes a search tool when a question concerns a topic that benefits from current information. The tool supplies content from the live web, which informs and grounds the generated response. Every response produced this way includes citations, so the user can easily check the sources personally. This behavior applies to the models that support web search, such as Fable 5.1, Opus 4.8, Sonnet 5 and Haiku 4.5.